An admin who wants Claude to answer questions in Slack about a GitHub repository, but not modify it, makes one selection for that repository. The option is called Read-only. To reach it, the admin opens Organization settings, goes to Claude Tag, and then to Claude's access. Choosing Read-only for the repository there gives Claude Tag read-only access to it.